# Forum answer: one expensive request on Claude Fable 5.1

**Question.** My Messages API chat on Claude Fable 5.1 holds about 100,000 tokens and costs a few cents per turn with prompt caching. I raised the cache duration from 5 minutes to 1 hour partway through, and the next turn cost around two dollars. Will every turn cost that now?

**Answer.** No. What you saw matches a test Anthropic ran on October 21, 2026. When a conversation was cached at 5 minutes, the first 1-hour request that added a turn got no cache read and wrote the full prompt at the 1-hour price, in all 55 trials. The charge came once: the next 1-hour request read the whole prompt, 36 times out of 36.

Your amounts line up too. With just over 100,000 tokens and `max_tokens` at 16, that rewrite cost $2.01 USD on Claude Fable 5.1 at list prices, against $0.026 USD for a cache-reading turn. Claude Opus 5.5 showed $0.80 USD against $0.020 USD.

Two related results may help later. A system prompt cached at 1 hour from the very first request was still read after the switch (12 of 12). Going down from 1 hour to 5 minutes triggered no rewrite: the request read everything and wrote just its new turn (12 of 12).

Compare your setup with the tested one. It covered Claude Fable 5.1, Claude Opus 5.5, Claude Sonnet 5.5 and Claude Haiku 5.5, with no tools, adaptive thinking and `high` effort. A cache breakpoint sat on the system prompt, alongside automatic caching or an explicit breakpoint on the last block. Conversations were about 5,000 or 100,000 tokens of filler, and the assistant turns were fixed single words without thinking blocks.